**I assume the Garner Health teams guarding core IP had to take Claude Code's auto mode exactly as it ships, with no way to adjust it. Is that so?**

That's mistaken. Auto mode relies on a classifier that evaluates each action a Claude Code agent wants to run and blocks those that look potentially harmful, and Garner Health's teams adjusted it. Anthropic reported in August 2026 that Garner's teams working on core intellectual property had been the most skeptical of skipping permissions before auto mode. Those teams learned to tune the classifier's injected prompts, making it more or less permissive to suit their work.